# Questions from MCP extension maintainers about SEP-3392

SEP-3392 (Extension Lifecycle) is a Final proposal of type Process for the Model Context Protocol (MCP), created 2026-09-25. It gives extensions the stages Experimental, Beta and Stable, each shown by a directory in the extension's repository.

**I have write access. Can I move my specification into `specification/beta/` myself?**
Not without approval. Entry to `specification/beta/` or `specification/stable/` happens only through a pull request that a Core Maintainer approves. The rule exists so that no extension advertises a stage that a SEP never granted.

**Do I still follow SEP-2133 for creating and promoting an extension?**
No. The creation, iteration and promotion steps of SEP-2133, along with its identifier rule, are superseded by the lifecycle rules of SEP-3392. The SEP-2133 requirement to validate extension data still applies.

**How can peers cope with a breaking change in my Beta extension if the identifier stays the same?**
An extension's `revision` setting, where it is present, gives a peer the means to reject a revision it does not recognize. This guards against misparsed data after a breaking change at the Experimental or Beta stage.

**Is there a reference implementation to test against?**
None exists. The SEP leaves all wire messages as they are and concerns process alone. Its landing at Final consists of documentation updates and specification directory moves.

**Is my extension safe from removal once it is Stable?**
No stage grants that. Core Maintainers can archive an Experimental, Beta or Stable extension, for instance after a vulnerability report.